**Code review: a per-environment usage report for Claude Platform (Python SDK)**

The organization uses workspaces, which partition its Claude API usage, to separate environments. Development handles experiments with lower rate limits, Staging handles pre-production testing with production-like limits, and Production serves live traffic with full rate limits and monitoring. The submitted script reports a week of Production usage.

```python
import anthropic

client = anthropic.Anthropic()

rows = client.beta.organization.analytics.usage.list(
    starting_at="2026-09-01T00:00:00Z",
    ending_at="2026-09-08T00:00:00Z",
    time_bucket_width="1d",
    workspace_ids=["wrkspc_01JwQvzr7rXLA5AGx3HKfFUJ"],
    group_by=["workspace_id"],
)

for row in rows:
    label = row.group.workspace_id or "default"
    print(row.starting_at, label, row.usage.total_tokens)
```

**Approved:** The Usage and Cost Analytics API is the right tool for workspace-level consumption, and the call through `client.beta.organization.analytics.usage.list` is correct. Daily buckets come from `time_bucket_width="1d"`, and grouping by `workspace_id` matches the read of `row.group.workspace_id`.

**Change requested:** Drop the `or "default"` fallback. It assumes that the default workspace appears without an ID, which describes the legacy Usage and Cost API, where its `workspace_id` is `null`. The Usage and Cost Analytics API reports default-workspace usage and costs under that workspace's own `wrkspc_` ID. To label such rows, compare `row.group.workspace_id` with that ID.

**On the author's comment about cleanup:** The pull request proposes archiving the default workspace now that three environment workspaces exist, or renaming it to "Legacy". Neither is possible. Every organization has a default workspace, and it cannot be renamed, archived, or deleted.